**Q: Some of our machines run Claude Desktop older than v5.1231.0. I figured `disableRemotePreviewScripts` alone would stop scripts in SSH and WSL HTML previews there. Right?**

No, that managed setting requires v5.1231.0 or later for the Code tab's Browser pane. On earlier versions, either update Desktop or also set `disableBrowserExternalNavigation` to `true`:

```json
{
  "disableRemotePreviewScripts": true,
  "disableBrowserExternalNavigation": true
}
```

The second key has a cost: users can't browse external sites on any computer that receives it. Check how it affects Cowork and chat before you set it.

It also doesn't help with the file pane. Both keys require v7.37095.0 or later there, so you have to update Desktop.